**A limit that may end on its own**

A customer-success manager at a résumé-building site sees that Anthropic has placed a limit on one user, and she wants to tell him whether it will lift and when.

The answer is in the `enforcement_actions` array of his Claude API user profile. An entry whose `type` is `restriction` means Anthropic has limited how it serves the end user until the action is resolved, and the end user may still be served in part. The entry's `id` (`enac_...`) is stable while the action is open, so she can use it to track the case. `expires_at` is the RFC 3339 time when the action ends on its own, after which it stops showing. It is `null` when there is no end date, and always `null` when `reason` is `account_compromise`. The array is absent under the `user-profiles-2026-09-04` and earlier beta headers.